**Uneven detail between two viewpoints**

A person asks an AI model about two opposing political positions and gets a thorough answer for one and a thinner answer for the other. Nothing was refused, but one perspective was favored. A blunter version occurs when the model declines outright to explain one side of an issue. Anthropic, the company behind Claude, uses the term political bias for both behaviors, calling the first subtle and the second obvious.